**What is anthropics/terraform-provider-anthropic for, and who looks after it?**

That GitHub repository holds the Anthropic Terraform provider, which Anthropic itself maintains. The provider lets you manage two things as code: your Anthropic organization and your Claude Managed Agents resources. You describe what you want in Terraform configuration files, then run `terraform init` and `terraform apply`. A workspace, for instance, is declared like this:

```hcl
resource "anthropic_workspace" "research" {
  name = "research"
}
```

The provider is in public beta, and its README warns that breaking changes may require updates to your configuration as development continues.